November 13, 2026, at about 17:00 UTC, is the cutoff for unverified domains in the Compliance API Activity Feed. Until then, the feed could record account-level activities (those that belong to a member's account, such as `account_deleted`) for members on domains that the parent organization had not verified. Those entries remain in the feed. For a member on an unverified domain, they come back with `0.0.0.0` as `ip_address`, `UNKNOWN` as `user_agent`, and, in `claude_user_settings_updated`, `null` for each `previous_value` and `current_value`. Verifying the domain restores most of these details.